**Frame-level access decides the Zoom rendering path**

Whether an app needs to touch individual video frames is the question that settles how to render video with the Zoom Video SDK on Windows. When frame-level access is required, the Raw Data Pipe, which delivers YUV420 frames to your code, is the path that provides it. In every other case the partner-built Zoom plugin in Anthropic's knowledge-work-plugins GitHub repository advises the SDK-rendered option: "Default recommendation: Canvas API unless you need frame-level access."